Consider a research pipeline on the Claude API that stores only Claude's conclusions and ignores the page text that web fetch retrieved inside code execution. Such a pipeline can have the nested `server_tool_use` and result block pairs removed from the response once the code execution call that consumed them has completed. This saves no tokens, since Claude works from the output of the code. The option is `"response_inclusion": "excluded"`, on `web_fetch_20260318` or later:

```json
{"type": "web_fetch_20260318", "name": "web_fetch", "response_inclusion": "excluded"}
```